**Q: Batch ended, but I got fewer answers from Claude than I sent requests. How do I see what went wrong and recover?**

An ended Message Batch doesn't mean every request succeeded. Retrieve the results and read the `result` field on each request. It shows one of four outcomes: `succeeded`, `errored`, `canceled` or `expired`. Results marked `errored` come with additional error information that you can inspect.

Your successful answers are unaffected, because one request's failure in the Message Batches API does not change how the others are processed. To recover, implement retry logic for the failed requests, identifying them by `custom_id`. Monitoring the batch's processing status regularly is also recommended.